**When Claude picks up its work after a VS Code reload**

Reloading VS Code while Claude is in the middle of a step doesn't necessarily end the work. As long as the reload cut Claude off within the past hour, the Claude Code extension's default behavior is to carry on with that step. Claude holds off in some situations, for instance when the session is also open in another Claude Code process. If you'd rather Claude pause until you're ready, clear the checkbox for the `continueAfterReload` setting.